# How to write a manual client-tool loop for the Claude API

These steps apply when your own code runs the tools that Claude calls (client tools) and returns their output. The loop starts when a response arrives with `stop_reason` equal to `tool_use`.

1. **Collect the calls.** Find every `tool_use` block in the response's `content`. There can be several, and a `text` block can come before them. Each one has a unique `id`, the tool's `name`, and an `input` object shaped by the tool's `input_schema`.
2. **Run the tools.** For each block, run the tool that it names and pass in its `input`. If the block belongs to the computer use or browser use toolset, it also has a `toolset_name` of `"computer"` or `"browser"`. Its `name` is then a member tool such as `screenshot` or `navigate`, so route it using both fields.
3. **Extend the history.** Build a new request that retains the earlier messages, then add the response's `content` as an `assistant` message without editing it.
4. **Answer every call.** Add a `user` message holding one `tool_result` block per `tool_use` block. A tool that failed still gets a block, with `is_error` set to `true`. Place this message directly after the assistant message, with nothing between them.
5. **Send the request.** Include the same `tools` that the first request had. The results let Claude continue its response.
6. **Check the stop reason again.** If the new response also has `stop_reason` of `tool_use`, return to step 1. Any other value calls for the handling that suits that stop reason.

For example, suppose a response contains two `tool_use` blocks and the second tool throws an exception. The `user` message in step 4 still holds two `tool_result` blocks, one with the successful output and one marked as an error.